Hannah is chief of staff at a forty-person company. Sales, the help desk and the CEO's office have each asked her for automation, and she wants to know whether one platform covers all three kinds of work.

Lindy, an automation platform whose AI agents are powered by Claude, spans three main categories, according to Anthropic's case study. In go-to-market workflows, the agents handle initial outreach and qualification, so sales professionals can build relationships and close deals. In customer support, they resolve routine queries, which leaves human agents the complex issues that need greater empathy and creative problem-solving. As executive assistants, they handle scheduling and information synthesis, giving leaders more time for strategic decision-making. Those three categories line up with the three requests on Hannah's desk.